**ZoomVideoSDKSessionContext**

`ZoomVideoSDKSessionContext` is the structure a Windows app fills in to join a session with the Zoom Video SDK. In the pattern from Zoom's VSDK_SkeletonDemo sample, as shown in the Zoom plugin for Claude, three fields are set: `sessionName`, `token` (which holds the JWT), and `audioOption.connect`, set to `false`. The context then goes to `joinSession` on the SDK object `sdk`.

```cpp
ZoomVideoSDKSessionContext ctx;
ctx.sessionName = L"session";
ctx.token = L"jwt";
ctx.audioOption.connect = false;
sdk->joinSession(ctx);
```